Omar's MCP server returns a staff profile whenever a client asks for its exact address, but no profiles show up when the client asks what resources are available. Nothing is broken. His server uses v2 of the MCP TypeScript SDK, and he registered the profiles with a `ResourceTemplate`, a URI pattern with variables, like this:

```typescript
new ResourceTemplate("example://users/{userId}", { list: undefined })
```

With `{ list: undefined }`, a template's instances are readable but unlisted: a client can read one by URI, yet none appear in `resources/list`. To make them appear there, Omar replaces `undefined` with a `list` callback that returns `{ resources: [...] }`, with the array holding the instances to show. If he only needs profiles to be fetched by a known ID, he can keep the current setting.